Why can Claude in Slack work on a mapping company's tile server code but not on its geocoder, when both sit in the same GitHub organization and the shared setup uses an organization-wide entry?

The setup is a Claude Tag Bundle, and an entry like `owner/*` names every repository that the GitHub App reaches in that organization. The GitHub App reaches the repositories that its installation covers. If the installation covers the tile server but not the geocoder, the wildcard doesn't include the geocoder.

The developer should check what the installation covers rather than edit the Bundle's entry. The same rule holds on github.com, with Claude's GitHub App, and on a GitHub Enterprise host that's set up in claude.ai, with that host's GitHub App. The Claude Tag API is a beta limited to Claude Enterprise organizations.